**Q: Should I load our team's coding conventions through a Claude Code hook, or put them in CLAUDE.md?**

Put them in CLAUDE.md if they never change. It loads without running a script and is the standard place for static project conventions.

A hook's `additionalContext` field, which passes a string into Claude's context window, suits information about the current state of your environment or the operation that just ran:

* **Environment state**, such as the current branch, deployment target, or active feature flags.
* **Conditional project rules**, such as which test command applies to the file just edited, or which directories are read-only in this worktree.
* **External data**, such as open issues assigned to you, recent CI results, or content fetched from an internal service.